The `policy-diff` skill of the regulatory-legal plugin in Anthropic's claude-for-legal repository has a negative-finding branch. It applies when a final rule or NPRM (notice of proposed rulemaking) shows no gap against the named policy on every requirement. Claude is told to skip the full per-requirement analysis and write one short paragraph, since a negative finding against the wrong target policy is "a routing problem, not a compliance analysis."

```markdown
## Policy Diff: [Regulation name] — [Policy name]

[REGULATION] doesn't appear to require a change to [POLICY NAME]. [POLICY NAME]
§[X] already covers [Y]. The policies this regulation actually touches are
[other-policy-1] and [other-policy-2] — rerun `/regulatory-legal:policy-diff` against those.

Review on [next cycle — e.g., "at the next annual policy review"] or if
[trigger — e.g., "the rule is finalized or amended"].
```